A connection to api.pagespool.com is made by Pagespool Game Builder for Godot, according to the Claude marketplace listing that includes it. That listing shows one other item next to it, a component called godot-game-design. Together these two parts make up what is included in Godot Game Design, a plugin for turning a described game into a finished one in Godot.